**No emails from risk detection. Self-hosted Claude Managed Agents, and the checks are running fine. Did I miss a step?**

Check whether email has been set up on your server. Risk detection in self-hosted Claude Managed Agents can send email alerts, but email must be set up on the server first. Turning on risk detection in the console and choosing the agents to review is one task, and setting up email on the server is another.

You can still read the results without email. Open the **Risk detection** page in the console on your server, where each risk and agent has its own row and high risk is listed first.